When someone sets up Claude Desktop on third-party (3P) through the in-app configuration window, the resulting locally authored configuration is saved as files on the device. Any API keys in them get encrypted, but only where the device's secure storage is available to the app. A managed profile can take the place of this local configuration. Those files are in the `configLibrary/` folder of the application-data directory.